# No need to sort Claude requests by type before batching

A developer holding some web search requests, some extended thinking requests and some plain summaries can submit them all together for asynchronous processing. Separate batches per request type are unnecessary, since the system handles every request on its own. That independent handling is what allows one Message Batch in Claude's Message Batches API to hold a mixture.